The Express implementation in the Zoom plugin's Zoom Apps security guide (anthropics/knowledge-work-plugins) is one `app.use` middleware. It calls `res.setHeader` for four of the OWASP security headers that Zoom's review requires, then calls `next()`. The guide's header table also lists `X-Frame-Options`, which this example does not set.

```javascript
app.use((req, res, next) => {
  res.setHeader('Strict-Transport-Security', 'max-age=31536000');
  res.setHeader('X-Content-Type-Options', 'nosniff');
  res.setHeader('Content-Security-Policy',
    "frame-ancestors 'self' zoom.us *.zoom.us"
  );
  res.setHeader('Referrer-Policy', 'same-origin');
  next();
});
```